# Engagement survey analysis in Claude Cowork: the workflow and its optional plugin

An engagement survey often ends with a large set of open-text answers, the free-form comments that employees write in their own words. Claude Academy's use case "Engagement survey to action plan" is an HR workflow for Claude Cowork, listed at 10 minutes, that reduces those comments to a one-page People brief. The brief holds the top themes, quotes that support each theme, and a 30-day action plan.

The workflow can start from the Human Resources plugin for Claude Cowork. That plugin is aimed at people operations broadly: it streamlines recruiting, onboarding, performance reviews, compensation analysis, and policy guidance. It ships with skills, which are invoked by slash names. Two of them are:

- `/org-planning`, for headcount planning, org design, and team structure optimization.
- `/people-report`, which generates headcount, attrition, diversity, or org health reports.

For survey work, the plugin's value is that `/org-planning` and its other org-health skills are already structured to cluster open text, weight it by frequency, and draft an action plan. Those steps match what a People brief requires, so the skills give an HR team a starting point to build on.

Installing the plugin is not a prerequisite. In some organizations an admin manages plugins, and the Human Resources plugin may not be available yet. A person in that position skips the plugin step and goes straight to the survey prompt, which works in Claude Cowork without it.